**A checklist for "does this make it faster?"**

*My manager forwards every Claude Platform announcement and asks whether it helps our latency. How do I triage these quickly?*

Ask whether the feature, model or setting could produce any of five effects:

1. Fewer calls.
2. A shorter time to first token (TTFT), the delay before the first output token.
3. Fewer output tokens.
4. Faster output.
5. Less time spent outside the model.

An announcement that could move one of these is a latency candidate. Passing this screen says nothing about how many seconds you will save, since the size of an effect depends on the model, the workload, traffic load, time of day and the network. Read the feature's own page, then test it against your eval.